**Q: Our checkout hook has been breaking all morning, yet the failed-sessions metric on our Claude Code self-hosted runners is flat. What am I missing?**

A checkout hook failure happens before the session's child process spawns, and that metric only covers what happens after spawn. On a Claude Code self-hosted runner (public beta, Team and Enterprise plans), `claude_code_self_hosted_runner_sessions_failed_total` increments when the child exits on its own with a non-zero code. That is either a crash or a setup failure after spawn.

Anything that goes wrong earlier, such as a checkout hook failure, a problem in git preparation or a token issue, shows up only in `session_init_errors_total`. Check that series for this morning's errors, and watch both series to see failures on either side of the spawn.